In the Python SDK, `client.beta.sessions.create` takes a `vault_ids` argument, a list of vault IDs, for a Claude Managed Agents (beta) session. A vault holds stored OAuth credentials, which the session uses for MCP tools that require authentication. The example assumes that `agent`, `environment` and `vault` were created earlier.

```python
vault_session = client.beta.sessions.create(
    agent=agent.id,
    environment_id=environment.id,
    vault_ids=[vault.id],
)
```